Cloud Storage, Cloud KMS and IAM are the Google Cloud services to enable on the project that will host a bucket for Enterprise Frontier Safeguards (beta) customer-owned storage. Do this ahead of running Terraform on `customer-bucket-setup-gcs.tf`, and only after logging in twice, once with the regular login and once with the application-default login. Each service is switched on by its name through `gcloud services enable`, shown here for a project with the ID `acme-claude-storage`:

```bash
gcloud auth login
gcloud auth application-default login

for service in storage.googleapis.com cloudkms.googleapis.com iam.googleapis.com; do
  gcloud services enable "$service" --project acme-claude-storage
done
```